**We plan to launch with zero data retention first and sort out product categories afterward. Any reason not to?**

Yes, the order has to be reversed. On Claude Platform, you classify each offering as promptable or non-promptable before you serve your own customers (end customers) with Enterprise Frontier Safeguards (EFS) or, on certain models, zero data retention (ZDR). The label decides which requirements the offering has to meet, so it can't wait until after launch.

An offering is promptable when end customers give Claude open-ended instructions and get open-ended output back. It's non-promptable when your product reliably limits the instructions, the output, or both. Classify every offering in a product separately. If you're unsure, contact your Anthropic account team before going live, and treat the offering as promptable until they answer.